**Q: What's inside the Workday Developer Agent plugin for Claude Code?**

It ships four components:

1. A skill that tells Claude when to delegate a task to Workday Developer Agent, Workday's agent for developing Workday Extend apps.
2. A local MCP server, started through the Workday CLI, `wdcli`.
3. A session start hook that checks whether you opened Claude Code in an Extend project.
4. A `/dev-agent-doctor` command, which checks your `wdcli` install, sign-in and IDE extension.

The agent itself runs in the Developer Agent panel of VS Code or Cursor, through an extension that you install separately.